A spend cap in Claude Enterprise pauses a member's usage once that member reaches it. The pause is not an outage, and nothing is queued to run afterward. Usage beyond the cap stays unavailable to the member until one of two things happens: the limit resets when the new month begins, or a request for more is approved and lifts it.